A sailing school's study app sends the full course manual to `claude-opus-5-6` with each student question. Its developer has turned on reuse of that manual and now has to tell the school's owner what each call will cost compared with before.

The feature involved is prompt caching on the Claude API, which she enabled in the TypeScript SDK with `cache_control: { type: "ephemeral" }` on `client.messages.create`. Her explanation has three parts. The first request is billed at full cost. Requests after it that repeat the cached context are cheaper. The reduction applies to the cached portion alone, so anything outside that portion gets no discount.

For the size of the saving, roughly 90% off the cached portion works as a rough guide. The price of a cache read differs by model, though, so she should not carry that number over to every Claude model.